**Pro subscriber here. Is file creation on out of the box, and can Claude install libraries it needs?**

Yes to both. On the Pro plan, and equally on Free, Max and Ultra, code execution and file creation is enabled by default. This is the Claude feature that runs code in a conversation to build spreadsheets, presentations, Word documents and PDFs. Network access is also enabled on these four plans, which allows Claude to install packages while it works. Keep one limit in mind: those packages come from approved sources. The defaults described here belong to Free, Pro, Max and Ultra, and Team and Enterprise organizations have their own settings, which owners control.